A backend engineer spends her weeks gluing generated code together by hand and has little time left for the product itself. She wonders whether other teams passed through the same stage.

Anything, a startup that helps non-technical people create software, did, according to Anthropic's case study. Before adopting Claude, Anything relied on models that were prone to outages. The team built multi-stage code generation pipelines, calling separate agents to produce code and manually splicing it in. It also used RAG pipelines (retrieval-augmented generation, which looks up material for a model to use) to locate relevant code and package documentation. This left little room to focus on the actual product.

With that setup, single-page applications were achievable for Anything. A production-quality product with databases, integrations and mobile deployment was a different problem entirely.